**Some team keeps maxing out its Claude Enterprise limit. Before I raise anything, how do I find out who it is and whether the work justifies it?**

Follow three sources in order. Start on the Usage page in Organization settings to find which group spends the most time at its spend limit. Next, run a smart report scoped to that group. Claude writes it from a sample of sessions, showing what the group works on and the spend attached. Then send the group a survey, answered inside Claude, asking what the work is worth to them. You end up with time at limit, the work behind it, and the group's view side by side. Smart reports are off by default and shouldn't be used to evaluate individual performance or make employment decisions.